A Python job that writes daily surf forecasts for a beach rental shop builds its own authorization header by hand before each call to Claude on Azure. The developer wants the SDK to take over that part.

Anthropic's Python SDK handles Microsoft Entra ID authentication for Claude in Microsoft Foundry through a token provider. With Entra ID authentication enabled on the Foundry resource, build the provider with `azure.identity` and hand it to `AnthropicFoundry` as `azure_ad_token_provider`:

```python
from anthropic import AnthropicFoundry
from azure.identity import DefaultAzureCredential, get_bearer_token_provider

token_provider = get_bearer_token_provider(
    DefaultAzureCredential(), "https://ai.azure.com/.default"
)

client = AnthropicFoundry(
    resource="example-resource",
    azure_ad_token_provider=token_provider,
)

message = client.messages.create(
    model="claude-sonnet-5-5",
    max_tokens=1024,
    messages=[{"role": "user", "content": "Summarize today's surf: 1.2 m swell, light wind."}],
)
print(message.content)
```

Replace `example-resource` with the shop's resource name. The `model` value is the deployment name: `claude-sonnet-5-5` is the default for Claude Sonnet 5.5, and a custom name goes there instead if one was chosen.